Marco, a tour guide on Claude's Max plan, notices that a line about a ferry operator has disappeared from the notes Claude keeps about him. Claude's background memory review, which runs from time to time on Pro, Max, and Ultra plans, can remove lines, and they may be restored.

Removed lines are kept for up to 30 days and then deleted, but the window for acting is shorter: he must contact Anthropic's support team within 14 days to ask for a restore. He should also avoid pausing or resetting memory in the meantime, because after either action the kept lines are usually deleted within a week. As with other deleted data, copies can remain in Anthropic's systems for up to 30 more days, or longer where the law or safety policies require.